On Rafael's laptop sit two files for his trivia app: a prompt template with a `{question}` placeholder and a list of test questions. He has not yet connected them and is unsure what the output of a test run should look like.

The third step of a prompt evaluation workflow joins them by feeding the prompts through Claude. Rafael takes each question from his dataset, merges it with the template to create a complete prompt, sends that prompt to Claude, and collects the response. With the question "What's 2+2?", for example, the completed prompt returns an answer like "2 + 2 = 4". He repeats this for every question in the dataset. The result is a collection of question-answer pairs, which is the material that a grader scores in the following step.